On the train home, a postdoc named Ilse wants to reread the analysis she discussed that morning at her bench workstation. Her old habit was to paste key passages into an email to herself, because the Claude Science desktop app worked only on the computer or server where it was installed.

That workaround is no longer needed. The desktop app has closed, and Claude Science now lives inside Claude, where it works on the web, on desktop, and on mobile. The same chats and projects appear on each, so a conversation Ilse starts at the workstation is there on her phone during the commute and in a browser on her home computer later. She opens Claude on whichever device she has and picks up the same chat or project.